"Bundle target" names each attachment of a Bundle to a place in Slack. A Bundle, in Claude Tag, is a named set of access such as connectors, repositories and plugins. When the attachment is to a channel, Claude can use the Bundle in that channel. When it is to a workspace, Claude can use the Bundle across the workspace, in public and private channels alike. Attachments can be made with the Claude Tag API, a beta that only Claude Enterprise organizations can use.